**Q: New to self-hosted environments. A Claude Code session on my runner seems frozen partway through a turn, and there's no terminal where I could approve anything. What's going on?**

A: One cause to check first is a waiting permission prompt. A self-hosted environment (public beta for Team and Enterprise plans) runs Claude Code cloud sessions on your own infrastructure, and those sessions have no terminal attached. When Claude makes a tool call that nothing pre-approves, the prompt appears in the session UI instead. Until the user responds there, the turn stays stalled. Open the session in the UI and answer the prompt. If the same tool keeps prompting, the runner's operator can pre-approve it by appending `--allowed-tools` rules after `"$@"` in the wrapper script that launches Claude Code.